"Unshare" appears next to each chat listed in Claude's **Shared chats** modal. Clicking it revokes access to the last snapshot the user shared for that chat, a snapshot being the view of the conversation that opens from its shared link. The modal is available to users on Free, Pro, Max, or Ultra plans under Settings > Privacy, by clicking "Manage" next to **Shared chats** in the **Privacy settings** section.